Developers who want their own Claude API requests to carry only new messages after the first turn make two additions. One is a request parameter:

```
thread
```

The other is a beta header:

```
message-threads-2026-08-12
```

Together they turn on message threads, which Anthropic announced in public beta on November 2, 2026 to give long conversations and agent loops smaller requests and a lower time to first token, meaning a shorter wait for the response to start.